A craft-supplies wholesaler's engineer fears that cancelling the credential used to install its Claude Enterprise MCP tunnel will cut off the live connection, so revocation has been postponed to "next sprint."

The delay protects nothing, because a running install doesn't need the setup token. That token lets the stack's setup component add a certificate authority (CA) through the tunnel certificate API, which is in beta. Waiting does carry a risk: whoever holds the token can add or revoke a CA on the tunnel until it is revoked or expires.

With the **Setup token** option, revocation happens as soon as setup passes. The engineer first deletes the stored `tunnel-setup` Secret, then asks an Owner (Owner or Primary Owner) to revoke the token under **Setup tokens** on the tunnel's page in claude.ai.